A prompt such as "Which Academy courses are about AI fluency for educators?" calls for a keyword search over Claude Academy, Anthropic's free learning site for Claude. The response is a ranked set of links that indicates which pages have video. Courses, lessons, tutorials, and use cases are all searched, unless the query is narrowed to a single content kind or a single product. In the Claude Academy connector, the tool that does this is `search_academy`.